**Estimating how much context an MCP resource will use**

A host that wants to show how large a file is, or to estimate how much of the context window a resource would take up, can rely on a byte count supplied by the Model Context Protocol (MCP) server. In the 2026-07-28 schema, that count covers the raw content, so it is neither the length after base64 encoding nor a number of tokens. Servers include it only if it is known, which means hosts may find it missing. The field is `size`, an optional number on `Resource`.